**I've always serialized tool output to one string. Should I stringify my search hits before returning them to Claude?**

For citable results, keep them as blocks. In Anthropic's Python SDK, a list of `SearchResultBlockParam` objects goes straight into the `content` of a `ToolResultBlockParam`. Both types come from `anthropic.types`, which also provides `TextBlockParam` for the text inside each result and `MessageParam` for typing your `messages` list. In this sketch, `tool_use` is Claude's tool call block:

```python
from anthropic.types import (
    MessageParam,
    TextBlockParam,
    SearchResultBlockParam,
    ToolResultBlockParam,
)

hits = [
    SearchResultBlockParam(
        type="search_result",
        source="https://docs.company.com/troubleshooting",
        title="Troubleshooting Guide",
        content=[TextBlockParam(type="text", text="First check the configuration settings.")],
        citations={"enabled": True},
    )
]

turn: MessageParam = {
    "role": "user",
    "content": [
        ToolResultBlockParam(type="tool_result", tool_use_id=tool_use.id, content=hits)
    ],
}
```